Moving an agent from `claude-opus-5-6` to `claude-sonnet-5-6` or `claude-haiku-5-5` does not take away the option of correctly typed tool arguments. Schema enforcement on tool inputs is offered for every model, and requests reach it through the Messages API at `/v1/messages`. On Claude Platform the option is called strict tool use, and a tool definition opts in with `strict: true`.